**AWS Marketplace plugin: report tools**

The AWS Marketplace plugin for Claude includes three report tools among the 11 tools on its Claude marketplace listing:

- `get_aws_marketplace_recommendations_report`
- `get_aws_marketplace_comparisons_report`
- `get_aws_marketplace_evaluation_report`

All three names start with `get_aws_marketplace_` and end with `_report`. They differ only in the middle word, which is recommendations, comparisons or evaluation.